`oauth_scope` is an optional body parameter of the Claude API's beta Update Federation Rule endpoint. It replaces the space-separated OAuth scopes granted on the tokens that the federation rule mints. A caller using an OAuth token can set it to `workspace:developer` or `workspace:inference`, and can manage rules that already have one of those two scopes. Other scopes, `org:admin` for example, may require a Console session.

```json
{"oauth_scope": "workspace:inference"}
```